# Timeline: A Late Export at Fairview

This illustration follows a site called Fairview through several runs of `morning-plant-pulse`, the overnight reporting skill in Anthropic's Claude for Manufacturing plugin. It shows what the skill prescribes at each point.

**First run.** No dashboard exists, so the run creates "Fairview: Operations Command Center", the site's only one. It has a Today panel and a Trend panel under the header "Updated [timestamp] · data as of [timestamp]". The run back-fills a day record for each production day the exports fully cover. Had there been nothing to back-fill, the Trend panel would state that there is no history yet, and week-over-week movers would be skipped instead of appearing empty.

**A later night, export missing.** Last night's export has not landed. The skill tells Claude to run anyway, to report the gap prominently, and never to reuse yesterday's data silently. The day is stored with this flag:

```
data_complete: false
```

The Trend panel, which plots OEE (overall equipment effectiveness) and its three components, output against plan and downtime minutes over 14 and 30 days from stored records, shows a gap for that day and not a zero. If only one line's export had been absent, the run would have reported on the data present and named what was missing.

**The export arrives late.** Someone re-runs the pulse for the same day. The complete record overwrites the incomplete one, and the existing dashboard is updated in place. A re-run never produces a second record or a second page.

**The dashboard is renamed.** A user changes the title. The skill lists this among its edge cases: the title lookup cannot find a renamed dashboard, so a new one is created, and the run says that this happened.